**Subagents and longer Claude Code sessions**

Subagents rank among the most practical ways to get more out of longer Claude Code sessions. A subagent is an isolated assistant that receives a delegated task, completes it in a separate context window, and returns just the information needed. That arrangement keeps the main context window of the long session clean and the conversation focused.